The session size settings `limits.max_event_read_bytes` and `limits.max_model_request_bytes` may need to move into the old configuration when self-hosted Claude Managed Agents rolls back. If you raised either one, copy its value into the old release's files, because a session that has outgrown the old limits ends permanently at its next turn. Leave both out when the target is 0.16.x or earlier: those releases don't start with either setting present.